`agent_with_overrides` is a `type` value for the `agent` parameter on Managed Agents (beta) session create. It references a saved agent by `id`, optionally takes a `version`, and overrides any of `model`, `system`, `tools`, `mcp_servers`, and `skills`. The overrides apply to that one session only. In the shape below, a question mark marks an optional field.

```
{type: "agent_with_overrides", id, version?, model?, system?, tools?, mcp_servers?, skills?}
```